Two alert channels tell Noor's team about new vulnerabilities: a Slack channel and a small internal service that verifies each message's signature before paging someone. Slack is still getting alerts, while the internal service has been rejecting every one.

Both are webhooks from Claude Security, the scanner in beta for Claude Enterprise plans, and her project was moved from the earlier version retired on November 23, 2026. A moved project's webhooks are copied where possible. Slack webhooks need no change. Other webhooks get a new signing secret and Standard Webhooks signatures, so a receiver that checks signatures refuses messages until it is updated. Refused messages are dropped after a few retries.

Noor should update the service promptly: click "Rotate signing secret" under Webhooks, then add the new secret to the receiver with a Standard Webhooks check.